Direction matters when checking a new MCP tunnel deployment on Claude Platform, where the feature is in research preview. The end-to-end test starts on Anthropic's side and calls an upstream MCP server, one that the tunnel's proxy routes to. If the Docker Compose stack includes the sample MCP server under the `echo` route, substitute your tunnel domain and call `https://echo.<your-tunnel-domain>/mcp`.